**I've been treating `last_sync_ended_at` as the last time our marketplace synced successfully. That's right, isn't it?**

It isn't. On a plugin marketplace in the Claude Enterprise Plugins API, `last_sync_ended_at` is when the most recent synchronization attempt finished, whatever its outcome, so a failed attempt counts too. Read `sync_status` alongside it to learn how the most recent synchronization went.

A timestamp also doesn't prove that any synchronization ran. For a connected repository that has not synchronized yet, the field holds the time the marketplace was created. It is `null` for a marketplace that is not synchronized.